A language tutor has students spread across several continents and is about to launch a vocabulary app. He has two worries: that faraway students will find it slow, and that he knows nothing about protecting a live app. Vercel's Claude Marketplace listing addresses both at the moment of deployment. It claims that, when deployed, every app is "milliseconds away from the user" with Vercel CDN, Vercel's content delivery network. It also says every deployed app is secured with Vercel Firewall automatically. By Vercel's account, then, the tutor's step is to deploy the app on Vercel; Vercel CDN deals with the distance to his students, and Vercel Firewall is applied automatically.